**Writing yes and no in a skill's header**

Fatima comes from operations work, where her config files say `yes` and `off`. While writing her first Claude Code skills, she kept typing those words in the settings block at the top of the file and then went back to replace each one with `true` or `false`.

That cleanup became unnecessary with Claude Code 2.1.218 (July 22, 2026). The release made boolean values in skill and plugin frontmatter, the name for that settings block, accept `yes`, `no`, `on`, `off`, `1` and `0` alongside `true` and `false`. Matching is case-insensitive, so `No` works as well as `no`. On that version or later she can write:

```yaml
---
context: fork
background: no
---
```